**Can I set `device_verify` on the Claude apps gateway to some huge number and forget about it? It's only throttling, right?**

It does more than throttle. `rate_limits.device_verify` caps sign-in code submissions per client IP address, and it is the control that prevents someone from guessing another developer's code. Raise it to what your rollout estimate requires and no further.

A properly sized increase is fine. At a limit of 1,000 submissions per 10 minutes, guessing remains impractical, because each sign-in code has 8 characters drawn from a 20-character alphabet and expires after 10 minutes.